Copying a TypeScript config from an old side project, Emeka notices that it has library checking switched off. He is setting up an ecosystem test project for the Anthropic SDK for TypeScript and wonders whether to leave the setting as it is.

He should change it. Ecosystem test projects type-check with `skipLibCheck: false`:

```json
"skipLibCheck": false
```

The reason is that the SDK's published types are then checked too. The ecosystem tests install `@anthropic-ai/sdk` from an `npm pack` tarball into small projects to check what users actually get across runtimes, module systems, TypeScript configs, package managers and bundlers, and the published types are among the things that the type-check has to cover.